Claude Code's `apiKeyHelper` can be any shell command that prints the current credential for an LLM gateway (an organization's proxy to the model provider) to stdout. Claude Code runs it through the system shell, so on Windows an executable or a PowerShell invocation both work. The command must print the credential and nothing else. On Claude Code v2.1.227 or later, the helper fails if a banner or a log line is printed alongside the key.